To cluster spatial transcriptomics data on a representation that accounts for spatial context, the Bio-Research plugin's scvi-tools skill (anthropics/knowledge-work-plugins) works in a learned latent space. Scanpy's neighbor step is pointed at it with `use_rep="X_resolVI"`, UMAP follows, Leiden clustering runs with `resolution=0.5`, and squidpy colors the spatial plot by `"leiden"`. That latent space comes from an already trained resolVI model (`scvi.external.RESOLVI`, here `model`) through `model.get_latent_representation(adata)`.

```python
import scanpy as sc
import squidpy as sq

adata.obsm["X_resolVI"] = model.get_latent_representation(adata)
sc.pp.neighbors(adata, use_rep="X_resolVI")
sc.tl.umap(adata)
sc.tl.leiden(adata, resolution=0.5)
sq.pl.spatial_scatter(adata, color="leiden")
```